Letting Anthropic past an AWS resource control policy (RCP) that denies outside principals takes one addition to the Deny statement. The change is needed so Anthropic's account, `804820989669`, can assume the roles for an Enterprise Frontier Safeguards customer-owned S3 bucket (beta). The statement's condition then contains this fragment, with your own organization ID in place of the example:

```json
"StringNotEqualsIfExists": {
  "aws:PrincipalOrgID": "o-exampleorgid",
  "aws:PrincipalAccount": "804820989669"
}
```

The new line is `aws:PrincipalAccount`. A statement that has a list of accounts under this key already should have the ID added to that list, with no duplicate line.